The API settings page in claude.ai (https://claude.ai/admin-settings/api-access, shown as **API** under **Organization settings**) is where the primary owner of a Claude Enterprise organization creates the Enterprise Admin API key that the Plugins API requires. A key made there is the organization's property rather than the creator's, and it continues to work after that person leaves. It should never be shared or committed to source control.